Runners chat for weeks with a marathon-training planner, and its backend rewrites old weekly summaries before each call. The team wants to know which models object to that habit.

The relevant check on the Claude API is preserved thinking. Today it applies to Claude Fable 5.2, Claude Mythos 5.2, Claude Fable 5.1, Claude Mythos 5.1, Opus 5.5+, Sonnet 5.5+ and Claude Haiku 5.5. On these models, each `thinking` block (the model's reasoning) carries a `signature` that records the conversation that produced it. When the block is replayed, it stays valid only if the conversation before it matches that record.

The Prefix checks page lists the models and says to go append-only. For the planner, that means leaving each summary as it was first sent and adding updated figures as new messages at the end.